**Lab: adapting a tag cost request to your own tag key (Python SDK)**

In this lab you run a Usage and Cost Analytics API cost report that includes chat and session tags, which label chats and Claude Code and Cowork sessions outside claude.ai projects. The report is in beta for eligible Claude Enterprise organizations.

**Step 1: authenticate.** Set `ANTHROPIC_API_KEY` to your Analytics API key.

**Step 2: run the baseline.** This program prints December 2026's cost for each `cost_code` value across projects, chats, and sessions.

```python
import anthropic

client = anthropic.Anthropic()

rows = client.beta.organization.analytics.cost.list(
    starting_at="2026-12-01T00:00:00Z",
    ending_at="2027-01-01T00:00:00Z",
    group_by=["tags.claude_apps[cost_code]"],
    limit=1000,
)

for row in rows:
    tags = row.group.tags or {}
    cost_code = tags.get("claude_apps", {}).get("cost_code")
    print(f"{cost_code}: {row.cost.amount} cents")
```

**Step 3: substitute your key.** Suppose your organization's tag key is `department`. The grouping becomes `tags.claude_apps[department]`, and the lookup becomes `.get("department")`. Leave `claude_apps` untouched in both places. This grouping is what brings chat and session tags into the report alongside project tags.

**Step 4: check your reading of the output.** With the baseline key, each row's `group` looks like `{ "tags": { "claude_apps": { "cost_code": "CC-4410" } } }`, which is why the loop descends through `tags`, then `claude_apps`, then the key. The number in `row.cost.amount` is in cents, so do not label it as dollars.

**Step 5: look for values you never defined.** If a printed value starts with `anthropic:unknown`, it is not one of the tag's values, so keep it apart from your real departments. Before you rely on the numbers, also review the considerations for a report by project tag, which apply to this report as well.